**Q: Is schema-shaped output limited to Opus, Sonnet and Haiku? We're about to try `claude-fable-5-1`.**

It isn't limited to those three families, and `claude-fable-5-1` is supported. Structured outputs make Claude's response follow a JSON schema that you send with the request, and on Claude Platform they work with three Fable models: `claude-fable-5`, `claude-fable-5-1` and `claude-fable-5-2`. Four Mythos models support them as well: `claude-mythos-preview`, `claude-mythos-5`, `claude-mythos-5-1` and `claude-mythos-5-2`.

With the Anthropic Python SDK, set `model="claude-fable-5-1"` in `client.messages.parse`, pass your Pydantic class as `output_format`, and read the result from `response.parsed_output`.